**A rebuilt AWS setup left one role out**

A pharmacy-staffing marketplace recreated its AWS roles from a template, and the template omitted `AnthropicVerification`. That role is the verification access granted to Anthropic when the account was linked in the Verification Portal, and its only permission is to read its own definition. A developer now wants to refresh the linked account and wonders whether the link has to be rebuilt from nothing.

The link survived, because removing verification access doesn't unlink an account. The refresh is what's blocked: for an AWS account or a Google Cloud project, the portal can't refresh the linked account while the access is missing. The order is fixed. An AWS account admin grants the access again first, and the developer refreshes the linked account after that.